`model: "no-model"` is an alternative marker for rows with no attributed model in Claude Enterprise Analytics API cost and usage reports grouped by `model`. Some of these rows have it instead of `model: null` before November 1, 2026 (UTC). Client code should handle the two values identically. A Python check on a parsed row, where JSON `null` becomes `None`:

```python
unattributed = row["model"] in (None, "no-model")
```